Sahil Lavingia, founder and CEO of Gumroad, put a number on what Claude did for his team's output. In Anthropic's Gumroad case study he reported: "Quantitatively, the team has increased our shipping pace by 300% — shipping 4 commits in the time it took to ship 1." Gumroad, an e-commerce platform for digital creators, had chosen Claude 3.5 Sonnet for coding tasks.